**Q: Why am I getting no Slack messages from Legal Builder Hub's registry-sync agent?**

Check whether a Slack MCP server is configured in your environment. The registry-sync agent in Anthropic's Legal Builder Hub plugin (claude-for-legal repository) is a scheduled agent that watches registries for new and updated community skills, weekly by default. Its Slack notifications require a Slack MCP server, which the README lists as a prerequisite. Without one, the agent writes its digest to a file instead, so the updates are still recorded even though nothing arrives in Slack.